To stop sign-in parameters from traveling through the user's browser in Sign in with Claude (beta), have your back end deliver them to `auth.claude.com` first, authenticated with its client assertion (the short-lived JWT that your identity provider issues). In exchange you get a `request_uri` that expires quickly, and the browser needs nothing beyond it and your app's client ID. This technique is called a pushed authorization request, abbreviated PAR.